IaC and Container Security are scanning types offered by the Snyk Security plugin in the Claude marketplace. IaC is short for Infrastructure as Code, and the plugin's listing says this type finds security misconfigurations in cloud infrastructure. Container Security has a different target: according to the listing, it scans container images for vulnerabilities. Both are among the plugin's five supported scanning types.